A bookkeeper at a consulting firm wants each Zoom Phone call tagged with a client code. The firm's developer sees the word "Add" in the endpoint names and starts looking for a write permission.

The granular OAuth scopes reference in the partner-built Zoom plugin, in the anthropics/knowledge-work-plugins repository, lists an update scope instead. Both Add a client code to a call history and Add a client code to a call log use:

```
phone:update:call_log:admin
phone:update:call_log:master
```

The verb in the scope string is `update`, and the resource is `call_log` for both endpoints. Only the `:admin` and `:master` forms are listed, with no unsuffixed version. The developer requests one of these two, and the same string is listed whether the tagging goes through the call history endpoint or the call log endpoint.